A release-notes bot gets connected to an external issue tracker, and the first time it tries to use that service the session goes quiet. The developer suspects a hang.

The pause is intended. In Claude Managed Agents, tools from a connected MCP server are granted through an `mcp_toolset`, and MCP toolsets default to the `always_ask` permission policy. Under `always_ask`, the session emits `session.status_idle` with `stop_reason.type: requires_action` and waits until your application sends a `user.tool_confirmation` event.

The bot's client should watch for that idle event and answer, using the event ID of the triggering `agent.mcp_tool_use` event:

```json
{ "type": "user.tool_confirmation", "tool_use_id": "sevt_abc123", "result": "allow" }
```

Sending `"result": "deny"` rejects the call. One exception applies to async tools: only the call that asks for confirmation waits, and `session.status_idle` might not come.